Measurable accuracy on an eval can hit a ceiling that the model did not cause: incorrect expected answers limit the score. Popular benchmarks are no exception, since meaningful label error is routine in widely used ones. To look for the problem, draw a sample of ten cases and work out each expected answer again, independently of the stored one. This procedure is the audit check that ground-truth labels are correct.